**The KYC Screener plugin: an overview**

KYC Screener is a plugin listed on the Claude marketplace at claude.com/marketplace/plugins/kyc-screener. Its listing summarizes it in one line: "Parses onboarding docs, runs the rules engine, flags gaps". KYC stands for know your customer, the checks a firm makes on who its clients are, and AML stands for anti-money laundering.

Four parts make up the plugin. Three are skills, named kyc-doc-parse, kyc-rules and xlsx-author. The fourth is a component that shares the plugin's name, kyc-screener.

The kyc-screener component covers the widest span of work. According to the listing, it parses an onboarding document packet, runs the firm's KYC/AML rules engine, screens against sanctions and PEP lists, and flags gaps for escalation. PEP is short for politically exposed person. The listing names two occasions for using this component: the onboarding of a new client, and a periodic refresh.

Of the three skills, xlsx-author is the one concerned with file output, not with KYC checks. It produces a .xlsx file on disk instead of driving a live Excel workbook. The listing calls this headless, meaning that no open application window is involved, and it describes the skill as intended for managed-agent sessions with no open Office app.